**Q: How do I get the Law Student plugin to brief a case, and will it hand me the holding straight away?**

Briefing is the job of the `case-brief` skill, one of those included in the Law Student plugin on the Claude marketplace. The listing says to use it when the user says "brief [case]", "what's the holding in" or "case brief", or simply pastes a case. The brief follows the student's preferred format.

Whether the holding comes first depends on the mode. In drill-me mode, which is one of the plugin's two learning styles alongside explain-to-me, `case-brief` makes the student state the holding first.